The Slop Test in the outreach-composer skill of Anthropic's small-business plugin bans eight email openers, saying they read as generated regardless of what follows: "I hope this email finds you well," "I hope you're doing well," "I wanted to reach out," "I came across your company and," "I've been following your work," "Quick question for you," "I'll keep this brief," and "I know you're busy, so." Claude is told to open instead with the specific reason for writing, such as a permit filing, a mutual customer or the thing that happened.